**My agent sends tool results back many times per task. With thinking clearing set to keep one turn, does each of those messages count as a new turn?**

Not if the message contains only `tool_result` blocks. For `clear_thinking_20251015`, the thinking block clearing strategy of the Claude API's context editing beta (header `context-management-2025-06-27`), such a user message continues the assistant turn already in progress. Every other user message begins a new turn, including one that mixes tool results with other content.

This matters with `"keep": {"type": "thinking_turns", "value": 1}`, because the turn in progress counts as that one turn. If the request's final message starts a new turn, thinking is cleared from all earlier assistant turns.